With a demo due tomorrow, the builder of a genealogy research agent wants a failing request to stop failing. His agent runs on Claude Managed Agents (beta, header `managed-agents-2026-04-01`) in a cloud sandbox set to `limited` networking, and a script inside it calls the Claude API. The rejection closes by suggesting a sandbox with full or unrestricted network access.

He should leave the networking setting alone. Messages about the Claude API's restrictions on `limited` sandboxes can end with that suggestion, but switching to `unrestricted` carries a risk: under `unrestricted` networking, anything in the sandbox can leave it. The remedy that avoids this risk is to keep the sandbox `limited`, find the Claude API calls in the sandbox code, and make them from outside the sandbox instead.